Every item is fetched when the Anthropic Terraform provider lists a tunnel's certificates with no limit given, and a limit of 0 has that same effect: it means all items, not zero items. To cap how many certificates are fetched, give the `anthropic_beta_tunnel_certificates` data source a number in its optional `max_items` argument.

```hcl
data "anthropic_beta_tunnel_certificates" "all" {
  tunnel_id = "tnl_..."
  max_items = 0 # same as leaving it unset: fetch all items
}
```